**What can be changed on an existing vault**

An operations lead at a travel startup set up a credential store for her Claude agents months ago under a temporary label. Now the label is wrong and the tags attached to it are stale. She is considering building a fresh store just to fix the wording.

She can edit the existing one. In the Claude API's Managed Agents beta, this store is a vault, which holds credentials that agents use during sessions. The Update a Vault endpoint, `POST /v1/vaults/{vault_id}`, takes two body parameters. `display_name` changes the human-readable name, and `metadata` changes the key-value tags. Both are optional.

To correct the label and the tags in one call, she sends both:

```json
{
  "display_name": "Booking agents",
  "metadata": {
    "environment": "production"
  }
}
```